The model ID `claude-fable-5-2` selects Claude Fable 5.2 on the Claude API. Anthropic designed Claude Fable 5.2 for demanding reasoning and for long-horizon agentic work. Three kinds of job are typical for it: agent sessions that last for hours, deep research that proceeds through many steps, and analysis that is taken all the way to a completed document, spreadsheet, or deck.